An airline's crew-rostering tool must reach Claude through a cloud platform. Its developer has `anthropic-java` in the Gradle file and is surprised that the integration for that platform isn't there.

The core library of the Anthropic Java SDK leaves cloud platform integrations out. Each platform has a separate add-on artifact with its own name. Two rules apply when installing one. First, the add-on goes beside `anthropic-java` and does not take its place, as the core artifact provides `AnthropicOkHttpClient`. Second, both carry the same version.

The pattern matches the one for the client-side MCP helpers add-on:

```kotlin
implementation("com.anthropic:anthropic-java:3.27.0")
implementation("com.anthropic:anthropic-java-mcp:3.27.0")
```

For the rostering tool, the developer swaps `anthropic-java-mcp` for the chosen platform's artifact name, found in Anthropic's list of platform integrations, and leaves both version numbers matched.